**Q: Minimum anthropic package version for the Skills cookbook? And how do I see which one I have?**

The Skills cookbook in anthropics/claude-cookbooks needs version 2.0.0 or later of the Anthropic Python SDK. Its CLAUDE.md gives this install command:

```bash
pip install "anthropic>=2.0.0"
```

If you are upgrading from an earlier version, restart the Jupyter kernel after the installation. To check the version installed in your environment, run the following one-liner, which imports the package and prints its version number:

```bash
python -c "import anthropic; print(f'SDK Version: {anthropic.__version__}')"
```